**My MCP App calls a tool from its UI and gets `-32602` in the MCP Inspector, but my server's logs show nothing at all. Where is that error coming from?**

Most likely from the Inspector itself. In the Apps tab of the web client, the Inspector acts as the host for your MCP App (a tool that carries UI) and enforces the app's grants. When the app's view sends `tools/call`, the host refuses it with `-32602` before it reaches the server in two cases: the tool's `_meta.ui.visibility` excludes `"app"`, or the server does not list that tool. Check both.

The host also polices navigation. If the frame tries to move away from the document that the host loaded, the frame is removed and the host displays the reason.